Dividing a document into smaller sections is the suggested approach for working with larger files in Claude. Splitting helps the material stay within the upload limits, such as 30MB per project file or 1000 pages per PDF in a chat. It is a tip to consider for best results when a file is big, not a required step for every upload.